# Silence versus a stated result: optional systems in `/pre-meeting`

The `/pre-meeting` skill in Claude for Financial Advisors distinguishes an optional system that was never read from one that was read and gave little back. The first leaves no trace in the prep doc, while the second gets a line.

## No trace

An unconnected custodian is omitted altogether. The skill calls for no read, no "pending", no gap line, no offer to connect it and no mention in the close. Only if the advisor asks what Claude would need is it named, as the accounts, scheduled transfers and open account alerts it would add.

The figures it shares with the portfolio platform then come from that platform. They are total account value, market value of securities, and cash and cash investments, per account and in total with the as-of date; top holdings by market value with any stale or unavailable price flag; unrealized gain/loss per account and for each position at an unrealized loss; the review window's realized gain/loss, short- and long-term; and completed deposits, withdrawals and distributions, with large ones called out.

The held-away alts check, which looks for alternative investments on a connected alts platform, is also optional. When none is connected, or the only one is a platform whose holdings the doc already reads, its line disappears, without a "pending" marker or a sentence noting the absence.

## A stated result

An alts read that returns `NOTHING FOUND`, or a count of none, is reported. The line says nothing was found in the platform for the household and what was searched (for a count of none, what was asked for), which shows the advisor that nothing was guessed. A connected platform that returns `PARTIAL` is marked "— alts coverage not checked; run /alts-brief if this household holds alternative investments".